Customers designing T-shirts in a print-on-demand app sometimes have to choose a fabric before the assistant can continue. Today the question appears as an ordinary chat line, and many shoppers miss it or type something that matches no fabric on offer.

Claude Code offers a pattern to copy. It promotes question-asking to a dedicated tool, so it can render the question as a modal, present options, and block the agent loop until the user answers.

An agent on the Claude API can be built the same way. The developer defines a tool for asking the shopper something, with typed arguments for the question and choices. The harness, the code that handles Claude's tool calls, draws the fabric picker and holds the loop until a selection arrives. Custom rendering is one reason to promote an action to a tool.